**Q: What can I do with the SMS Consent endpoints in Zoom Phone?**

One thing only, because the SMS Consent tag contains a single operation. The Zoom Phone API reference in the partner-built Zoom plugin of anthropics/knowledge-work-plugins lists it with the operation ID `getNumberConsentOptStatus`:

```
GET https://api.zoom.us/v2/phone/sms_consent/{consentId}/phone_numbers/opt_status
```

The call lists the opt statuses of phone numbers assigned to an SMS consent, which `{consentId}` identifies. No create, update or delete operation appears under this tag. The SMS Campaign tag is different in that respect: its `/phone/sms_campaigns/{smsCampaignId}/phone_numbers/opt_status` path accepts both `GET` and `PATCH`.